**SDK MCP servers in the Claude Agent SDK**

An SDK MCP server is a Model Context Protocol (MCP) server that executes inside your Claude Agent SDK application. It lets you define custom tools directly in your application code, so you don't have to run a separate server process. It is one of the ways an agent can get MCP tools, alongside stdio servers (local processes) and HTTP or SSE servers (remote services reached by URL). Choose it when you are the author of the tools.